**Q: We run the Claude apps gateway against a single Bedrock region, and I'd like a backup. How do I set that up?**

List more than one entry under `upstreams` in `gateway.yaml`. The gateway tries them in order and moves to the next on a response that fails over. This works across regions, accounts, or providers. Multiple upstreams of the same provider must each set a distinct `name:`.

```yaml
upstreams:
  - name: bedrock-pt
    provider: bedrock
    region: us-east-1
    auth: {}
  - name: bedrock-od
    provider: bedrock
    region: us-west-2
    auth: {}
```

Before mixing providers, note that failing over between cloud providers, or to the direct Anthropic API, changes which agreement, geography, and other terms govern the request.